Mei, a level designer, builds interactions through visual scripting and does not write code. A programmer colleague mentioned a Zoom meeting function that he had called in their Unreal Engine project, and she has planned a scene around it. She assumes that she can reach the same function from her side.

That assumption needs checking. The Unreal Engine wrapper for the Zoom Meeting SDK is exposed in two ways, through C++ and through Blueprint. The Meeting SDK Unreal Guide in the partner-built Zoom plugin for Claude advises: "Confirm C++ wrapper method availability vs Blueprint wrapper availability."

The guide treats availability as a separate question for each side, so her colleague's success in C++ does not settle the matter for Blueprint. Mei should look up the method she needs and confirm that the Blueprint wrapper offers it before building on it.